**Q: I'm new to administering Claude Enterprise and inherited our single sign-on setup from someone who left. When our Standard and Premium seats get switched over, will I have to redo SSO or verify our domain again?**

You won't have to redo either. SSO configuration and domain verification are org-level settings, meaning that they belong to the organization as a whole, and the rename from Standard/Premium to Claude Enterprise seats leaves them completely unaffected. SCIM provisioning is a separate matter. If your organization uses SCIM, confirm before migrating that all Claude Enterprise users are listed in your identity provider, and if group mappings are enabled, check afterward that group assignments reference the new seat type.